Per-message effort reaches a different number of Claude models depending on the platform. The feature, a Messages API beta, sets a new effort level for later turns with a `system` message. The counts are:

| Platform | Models |
| --- | --- |
| Claude API | 10 |
| Claude Models on Google Cloud (Anthropic managed or Google managed) | 10 |
| Microsoft Foundry (hosted on Anthropic) | 10 |
| Claude Platform on AWS | 8 |
| Amazon Bedrock (`bedrock-runtime`) | 6 |
| Microsoft Foundry (hosted on Azure) | 5 |
| Amazon Bedrock | 3 |